**Self-test: when the standard cloud account link is the wrong move**

Anthropic's Verification Portal links a cloud account to an Anthropic organization, but some companies need another route or have to wait. Decide what each one should do, then read the answer.

**1. A company wants Enterprise Frontier Safeguards (EFS) on Amazon Bedrock.**
It starts the link from AWS and follows the EFS procedure for Bedrock. The portal's ordinary linking steps don't apply.

**2. A company wants zero data retention (ZDR) on Amazon Bedrock.**
This link also starts from AWS. ZDR for end customers has a dedicated setup procedure. For the company's own use, it asks its account team how to begin.

**3. A software vendor's customers reach Claude through its product on Claude in Microsoft Foundry.**
The vendor doesn't link the Azure subscription. Its Anthropic account team links the vendor's Foundry organization.

**4. A vendor offers EFS to customers and also has an internal organization. An admin wants to open the portal from the internal one.**
The admin should wait. Opening the portal from that organization, or switching to it inside the portal, can block its link to the customer-serving organization until the two are linked.

**5. A team wants to link the standard AWS account associated with its AWS GovCloud (US) account.**
It contacts the account team first, as it would for the GovCloud account itself. The same holds for an account that already has ZDR or a data retention exemption, for an account that another of the company's Anthropic organizations uses, and for a company that offers end customers ZDR, which must plan how to separate eligible traffic before linking anything.